A developer using Claude Code might want edited files formatted automatically, or want an alert once Claude is done with a task. A team might want dangerous operations, like changes to production files, stopped outright, or want every executed command logged for compliance. One feature covers each of these needs: hooks, the commands Claude Code runs deterministically at specific moments in its lifecycle.